**The deep-review skill example**

The deep-review skill is an example in Anthropic's April 7, 2026 guide to Claude Code subagents, built for comprehensive code review. Running `/deep-review` triggers a three-part analysis by subagents, which are isolated Claude instances with their own context windows. The skill's description mentions reviewing staged changes before commits, so Claude can also reach for it automatically when that context comes up, without the command being typed.